**Worked example: adding a beta helper to the Anthropic TypeScript SDK**

Suppose a contributor to anthropic-sdk-typescript is writing a new beta helper that accepts a zod schema and makes a request. The repository's CLAUDE.md settles most of the design.

*Name and location.* Beta helpers carry the prefix `beta`, as `betaZodTool` and `betaTool` do, and they live in `src/helpers/beta/`. GA helpers stay in `src/helpers/`. To be available as the subpath `helpers/beta/<name>`, the helper has to be one flat file, because the wildcard export doesn't resolve a directory:

```
src/helpers/beta/<name>.ts
```

*The schema library.* `zod` is an optional peer dependency. Callers pass their own zod schemas to the helpers, so the SDK has to use the caller's copy of the library.

*The request.* Since this helper makes requests, it accepts `requestOptions` and tags each request with `helperHeader(...)` from `src/internal/stainless-helper-header.ts`. The SDK merges `options.headers` last, so a caller who sets an explicit `anthropic-beta` header wins. For comparison, `parse` adds `structured-outputs-2025-12-15` itself.

*A design check.* If the feature turns out to be cross-cutting behavior, it belongs in middleware or request options, and an `xWithY` method variant is the wrong shape. Placed there, it reaches `create`, `stream` and `toolRunner` alike.

*The pull request.* Every package has its own `CHANGELOG.md`, and the contributor adds a line to the changelog of the package being changed. Should the work change a public type, that change is described in the type's doc comment and in the changelog line.